An incognito chat with Claude is not meant to appear in your usage summary, and neither is a conversation that draws on a health integration like Health Connect or Apple Health. Conversations that used linked accounts in Personal Finance are excluded too, titles included. These exclusions are part of the design of Claude's monthly recap, the Reflect page available on Free, Pro, Max and Ultra plans when memory is on. One thing is still kept for excluded conversations and sessions: the record of how long Claude was open during them.